Documents obtained in US discovery may not be free to use for any purpose, since a protective order or Rule 26(c) may restrict them; the instruction in that case is "Check the order." Elsewhere, comparable limits commonly apply, and the instruction becomes "Check the local rule." Both points sit alongside a fuller treatment of England & Wales in the disclosed-document use restrictions of privilege-log-review, a skill in the litigation-legal plugin of Anthropic's claude-for-legal repository on GitHub.